A backend engineer has copied a sprawling agent setup from a colleague and can no longer tell which settings add abilities and which are the bare starting point. A stripped-down reference exists in the guided demo of Anthropic's agent-sdk-workshop repository. In `agent.py`, the `build_options()` function assembles the Python Claude Agent SDK configuration, and with all toggles in `config.py` set to `False` it returns:

```python
ClaudeAgentOptions(
    model="claude-sonnet-4-6",
    system_prompt=BASE_SYSTEM_PROMPT,
    mcp_servers={},
    allowed_tools=[],
    agents=None,
    hooks=None,
    permission_mode="bypassPermissions",
)
```

This amounts to a model and a system prompt. `mcp_servers` and `allowed_tools` are empty, and `agents` and `hooks` are `None`. The engineer can compare the colleague's options against this baseline: the demo's tools stage fills in `mcp_servers` and `allowed_tools`, and its sub-agents stage fills in `agents`.